Kofi develops a field-service app at a company whose IT team manages Claude Code. His Mac has Xcode 27 with iOS simulators, Claude Desktop is up to date, and he asks plainly for the app to be run on a simulated iPhone. The live device view never shows.

That view is the iOS Simulator pane, a public beta feature of Claude Code Desktop on macOS. In an organization that manages Claude Code, the simulator tools may be disabled by policy, and this can keep the pane from opening. Since Kofi has already ruled out his wording, his Xcode setup, and the v1.24012.0 minimum version, the organization's policy is the next thing to check with whoever manages Claude Code there. If an Owner turned off simulators, he asks them to turn the **Mobile simulators** toggle back on, then quits and reopens Claude Desktop.